**My agent needs to run a vendor's command-line tool, and now and then curl an API directly. There's no MCP server involved. How should it authenticate in Claude Managed Agents?**

Use an `environment_variable` credential in a vault, the Managed Agents credential store. It suits any service that authenticates through an environment variable, including CLIs, SDKs and direct `curl` calls from the `bash` tool. One condition applies: the client has to send the secret verbatim in the request. The sandbox holds only an opaque placeholder, which is replaced with the real value as the request leaves, so check that your vendor's tool passes the value along unchanged. Substitution covers headers and body only, and self-hosted sandboxes don't yet support this credential type.